Two events end a Java loop over a Claude Managed Agents session stream. The first is the session going idle for any reason except `requires_action`, which signals that the client still owes an answer. The second is the session being terminated, so a loop that watches only idle events is missing an exit. With the Anthropic Java SDK's beta API, that second exit is `event.isSessionStatusTerminated()`.

```java
try (var stream = client.beta().sessions().events().streamStreaming(session.id())) {
    for (var event : stream) { // Java SDK 3.3.0+
        if (event.isSessionStatusTerminated()) break;
        if (event.isSessionStatusIdle()
            && !event.asSessionStatusIdle().stopReason().isRequiresAction()) break;
    }
}
```